# Questions and answers: remote and cloud sessions in Claude Code 2.1.273

**Can a remote-controlled session be forked from the Claude app?**
Yes, starting with Claude Code 2.1.273. The feature applies to sessions started with `claude --remote-control` or with the `/remote-control` command.

**Where does the fork run?**
It runs on your computer, as a background session.

**A cloud session couldn't be created. What does the error say?**
When the reason is that your Claude login expired or was revoked, version 2.1.273 tells you to run `/login`. For GitHub problems, the cloud-session error was improved to show the cause when it is an IP allow list, a suspended app installation or SAML single sign-on, replacing a generic install hint.

**What happens when a certificate or proxy blocks a connection during a session?**
The release improved the in-session SSL certificate and proxy connection errors. They give the error code along with what to fix. If a corporate certificate authority (CA) is untrusted, for instance, the message names `NODE_EXTRA_CA_CERTS`.

**Where do admins find the "Share cloud sessions" setting?**
In Claude Code on the web, it sits under Data and privacy as of the 2.1.273 release. It was previously on the Claude Code page.

**Who can manage that setting after the move?**
Data and privacy admins can also manage it in its new location.

**What do new web users see first?**
New users without a cloud environment on Mac and Windows had been shown a full-page desktop-app download screen. The release removed it, and they go straight to setup.